A developer at a webinar company wants one full test of an attendee's setup, with numbers updating on screen while it runs and a summary at the end.

In the Zoom Probe SDK this is the comprehensive diagnostics step, the fourth of five in the lifecycle described by the probe-sdk skill of the Zoom plugin for Claude. It starts with one call:

```js
startToDiagnose(jsUrl, wasmUrl, config, statsListener)
```

The arguments are `jsUrl`, `wasmUrl`, `config` and `statsListener`; the SDK's network probing runtime is built on JS/WASM plus a domain endpoint. After starting, the app streams live stats and waits for the final report payload. The developer can show the live stats as they come in, but the summary has to wait until that final report arrives. A typical report includes the network diagnostic result, basic info entries and supported feature entries.